**From "G5 U2 L3" to an exact lesson lookup**

Shorthand such as G5 U2 L3 gives an OpenSciEd lesson's place in the curriculum, but Claude writes it out in full as Science Grade 5, Unit 2, Lesson 3 before passing it on. A known position permits the most precise search of the Learning Commons Knowledge Graph:

```
ordinalName="Science Grade 5, Unit 2, Lesson 3"
```

That parameter goes to `find_curriculum_lessons` together with `author="OpenSciEd"`. The `k12-lesson-differentiation` skill, part of anthropics/k12-teacher-skills, ranks this `ordinalName` mode as the one to prefer whenever the position is available.